**Am I right that oasis-b's RPG Maker plugin for Claude can show how all the maps in my game link together?**

You are. The `/world-map` command of RPG Maker Helper by oasis-b draws every RPG Maker map and how the maps connect, presented as a diagram. It covers all of the project's maps, which sets it apart from `/explain-map`, the command in the same plugin that walks through the exits and events of a single map. RPG Maker Helper is listed in the Claude marketplace, is meant for RPG Maker MV and MZ projects, and is read only.